An interactive fiction editor keeps each manuscript chat in the browser's local storage, which is filling up. The developer wants to discard old turns once they have been summarized.

Threshold compaction on the Messages API (beta `compact-2026-01-12`, edit `compact_20260112`) allows this. The API ignores everything before a `compaction` block, the block that holds the summary, so a client can drop the compacted messages and send only the `compaction` block and what follows it.

Two situations call for holding on to the history. If the block's `content` is `null`, no summary was written and nothing was compacted, so the original messages must stay. If the app uses async tools, a tool call can still be running at the `compaction` block, and trimming is not always safe. In that case, keeping the original messages and letting the API remove them is the option that is always safe.